**Pasted text in `uploads/`**

The `uploads/` folder of a session's working directory holds more than attached files in Claude Desktop on third-party (3P) version 20.12914.0 or later. It also keeps a copy of each long text that the user pastes into a message. This applies in tasks, and in chats where Claude can run commands.